`@mcp-ui/client` is a package of React components for rendering and interacting with MCP Apps views in a host application. MCP Apps are interactive HTML interfaces that Model Context Protocol (MCP) servers return to a chat. For a developer building an MCP client, the package is the framework route, one of two options for supporting MCP Apps. The other option is to build on the App Bridge module that the MCP Apps SDK includes.